**The plugin manifest: location, count, and length caps**

The manifest of a plugin uploaded through the Plugins API for Claude Enterprise lives at `.claude-plugin/plugin.json`. An upload contains exactly one, and it has to declare a `name`. Its `name` and `displayName` are each capped at 64 characters, while `description` is capped at 500.

```json
{
  "name": "release-notes",
  "displayName": "Release Notes",
  "description": "Drafts release notes."
}
```

These rules hold both for creating a plugin and for creating a version.